In some organizations the `/web-setup` command of the Claude Code CLI, which links GitHub for cloud sessions, is off limits, and using cloud sessions depends on an Owner turning them on. This is the situation of an organization that has the HIPAA configuration applied. The Owner can enable Claude Code cloud sessions only once the unified HIPAA configuration is in place, so the person to ask about both its status and cloud session access is an Owner.